**After signing in on my hand-configured test machine, Claude Desktop popped up "Apply settings from your organization?" Can I just close it?**

Closing it quits the app, and so does choosing **Quit** or pressing Esc; Claude Desktop then asks again at the next launch. The window lists a **Gateway base URL**, which is the address Claude for Government gives the app for model inference. Expand that entry and check that the address is on your agency's Claude for Government host. Click **Allow** only if it is. Until you click **Allow**, none of your organization's settings take effect in the app.